**Q: Odd one. Our Claude Tag connection works fine in one channel and fails in another. Did the credential go bad?**

The credential isn't the likely cause. When a Claude Tag connection works in one channel but not another, the connector, or the bundle that holds it, likely doesn't apply to the failing channel. To check, open the failing channel's page from the **Channels** tab under **Claude's access** and see whether the connector is listed in its **Claude's access** table. Then rerun the test in a new thread. The Troubleshoot Claude Tag setup page has an entry for this case, titled "A connection works in one channel but not another".